# Code review: a managed settings file for Windows machines

**Change description:** "Stop Claude Code terminal sessions from downloading the skills and plugins developers enable on claude.ai, turn off Anthropic-bound telemetry, and cover WSL sessions in Claude Code Desktop." The file is `C:\Program Files\ClaudeCode\managed-settings.json`.

```json
{
  "syncClaudeAiSkills": false,
  "env": {
    "CLAUDE_CODE_DISABLE_NONESSENTIAL_TRAFFIC": "1"
  }
}
```

**Comment 1: plugins still sync.** Each kind has its own key, so add `syncClaudeAiPlugins`. These keys suit us because we're keeping the organization's **Plugins and skills** setting on. Switching that setting off on claude.ai would stop both kinds as well, and on v2.1.273 or later Claude Code would remove the ones already synced.

**Comment 2: telemetry is correct.** The variable turns off usage metrics, error reports, and surveys bound for Anthropic on every device that gets the policy. Per-category variables exist if we later want finer control.

**Comment 3: WSL isn't covered.** A Code session in a WSL 2 distribution resolves policy through the WSL discovery path, and Windows-only sources such as this file don't reach it without `wslInheritsWindowsSettings: true`. That key can go here or in the HKLM registry.

**Comment 4: scope.** The sync keys address downloads from claude.ai. Blocking skills, agents, hooks, and MCP servers from user and project sources is the job of `strictPluginOnlyCustomization`, and locking skills with it also stops claude.ai skill syncing.

**Revised file:**

```json
{
  "syncClaudeAiSkills": false,
  "syncClaudeAiPlugins": false,
  "wslInheritsWindowsSettings": true,
  "env": {
    "CLAUDE_CODE_DISABLE_NONESSENTIAL_TRAFFIC": "1"
  }
}
```